For a wedding-photography studio, a developer wrote rules for naming and sorting gallery files. He then pasted about 1,400 characters of those rules, wrapped in `<rules>` tags, into the summary field at the top of the file.

That field is the `description` of an Agent Skill on Claude Platform. Along with `name`, it is one of two fields that the YAML frontmatter of `SKILL.md` must have. His text fails twice: the limit is 1,024 characters, and XML tags are not allowed. Deleting everything would not fix it, because the field must be non-empty. Its job is to say what the Skill does and when to use it, so he writes:

```yaml
---
name: sorting-gallery-files
description: Renames and sorts wedding gallery files by event segment. Use when a photographer delivers a new shoot.
---
```